Suppose 4,000 leases are waiting to be summarized with Claude Opus 5.6 and someone needs a budget figure. A generic estimate may be off, since the length of the output shifts with each document and even between repeated runs. The more reliable route is to send a handful of those leases through the model, price every response from its token counts, average the results, and multiply the average by 4,000. The rates for that pricing step come from the Claude API Pricing page.